**Which MCP tool arguments can be mirrored into headers**

Strings, booleans and integers are the only tool parameter types that Model Context Protocol (MCP) revision 2026-07-28 lets a server mirror into HTTP headers on the Streamable HTTP transport. An integer has a further limit: its value has to lie between −2^53+1 and 2^53−1, JavaScript's safe range. A parameter declared as `number` is excluded. The annotation bound by these type limits is `x-mcp-header`, which names the resulting `Mcp-Param-{name}` header. Of the two properties below, the first is permitted and the second is not:

```json
"shard": { "type": "integer", "x-mcp-header": "Shard" },
"ratio": { "type": "number", "x-mcp-header": "Ratio" }
```